On a weekend with no budget, a hobbyist wants to build an astronomy question bot on Claude that looks up figures in Wolfram Alpha. He wonders which credential Wolfram Alpha expects and whether getting one costs money. The Claude Cookbook recipe "Using the Wolfram Alpha LLM API as a tool with Claude" (April 3, 2024) requires a Wolfram Alpha App ID, the identifier sent with each query to the Wolfram Alpha LLM API. He can sign up and create a new App ID for the project for free. The recipe's Python code keeps it in a constant:

```python
# Replace 'YOUR_APP_ID' with your actual Wolfram Alpha AppID
WOLFRAM_APP_ID = "YOUR_APP_ID"
```

The text `YOUR_APP_ID` is only a placeholder, so he swaps in his real AppID. The recipe then places this value in the `appid` parameter of the request URL.